**I heard Legora uses Claude Code for development too, not just Claude inside its product. Correct?**

Correct. In addition to running Claude within its legal platform, Legora uses Claude Code to accelerate its software development, according to Anthropic's customer story about the company. The story frames this as part of Legora's expanding collaboration with Anthropic. Legora CEO Max Junestrand said, "Technology doesn't stand still—you have to stay at the forefront of innovation to deliver the best services to clients." He added that Legora continues to innovate and evolve its solutions and requires partners that enable it to do so.